**Does compacting messages touch the system prompt's cache?**

*Q: Compaction only rewrites conversation history, so my cached system prompt should be unaffected, shouldn't it? It's a huge product manual.*

It is unaffected only if it has its own breakpoint. When threshold compaction (Claude Messages API beta, `compact-2026-01-12`) runs, the summary is new content that must be written to the prompt cache. Without additional breakpoints, the cached system prompt is invalidated as well and gets re-cached along with the summary.

Put `"cache_control": {"type": "ephemeral"}` at the end of the system prompt to cache it separately from the conversation. After each compaction, the manual is then read from cache, and the summary alone is written as a new entry. A long system prompt stays cached this way across multiple compaction events.